**Q: Admin question. I set `effortLevel` to `medium` in our Claude Code managed settings to lock everyone there, yet developers are running at `xhigh`. What went wrong?**

Nothing is broken, because `effortLevel` in managed settings is a default rather than a lock. Claude Code resolves effort in a fixed order and takes the first item that applies: the `CLAUDE_CODE_EFFORT_LEVEL` variable, a level picked in the session, the `--effort` launch flag, settings, and finally the model's default. A managed `effortLevel` enters at the settings step, so users can still change the level with `/effort` or `--effort`.

To keep users at or below a level, set `maxEffortLevel` instead. That cap also limits the level at which skills and subagents run when they set their own `effort`.